Internal XML tag leakage is an artifact of running Claude Opus 5 with thinking disabled: `<thinking>` tags or other internal XML tags can show up in the visible response. A system prompt rule that tells the model not to think or not to reason makes leakage more frequent, so such a rule should be removed. When instructing against the tags, use a general rule such as "Do not include internal or system XML tags in your response." Calling out thinking tags by name works less well.